Harmless-looking calls that come back denied in a Claude Managed Agents session do not prove that the server considers them dangerous. Under the `auto` permission policy, exhausted credits or a reached spend limit in the organization are examples of what can produce a denial with no determination behind it. Before treating a denial as a risk finding, read `evaluation.evaluated_permission.reason_code` on the tool-use event: `indeterminate` marks a call left undetermined, and `high_risk` marks one that the server evaluated as high-risk.